Monday morning, an account executive at a logistics software company has four calls booked and a manager asking about the state of his deals. His customer records live in Salesforce, and he is behind on updating them.

The Salesforce in Claude plugin addresses that routine. With it, sellers can do four things in Claude: research companies, prep for calls, review pipeline, and draft CRM updates. A pipeline is the set of deals a seller has in progress, and the CRM is the customer record system, here Salesforce.

Mapped onto his day, he can research the four companies he is about to call, prepare for each conversation, review his pipeline before answering his manager, and have Claude draft the record updates he owes. Anthropic announced the plugin under the title "Bringing Salesforce into Claude."